The `agents` parameter in the `query()` options is the recommended way to define subagents in Claude Agent SDK applications. It places each subagent, a separate agent instance that the main agent can spawn for a focused subtask, directly in the application's code. Two other routes exist: markdown files in `.claude/agents/` directories and the built-in `general-purpose` subagent. In Python, the recommended form looks like this:

```python
from claude_agent_sdk import ClaudeAgentOptions, AgentDefinition

options = ClaudeAgentOptions(
    agents={
        "code-reviewer": AgentDefinition(
            description="Expert code review specialist.",
            prompt="You are a code review specialist.",
        ),
    },
)
```